**PHP LSP installed. How do I get Claude to use it?**

Work with your PHP files as normal. According to the plugin's Claude marketplace listing, Claude automatically gains enhanced PHP intelligence once PHP LSP is installed in Claude Code. The listing says that Claude then draws on the language server, Intelephense, for three things: better code understanding, accurate suggestions and reliable refactoring assistance. One condition applies, which is that Intelephense must be installed globally. If you have not done that yet, run:

```
npm install -g intelephense
```